**For the "Try speaking out loud" exercise, should I outline my points beforehand so Claude gets a clean summary?**

Skip the outline. In this exercise from Claude Academy's AI Fluency for Scientists (beta), you deliberately don't plan what you will say or tidy your thoughts first. Choose a recent work problem, or something you've been struggling with, that your sharing rules (your own rules about what data you'll share with an AI) allow you to discuss. Then set a two-minute timer and keep dictating to Claude until it goes off. Say whatever comes to mind, such as why the problem matters, what you have tried and what worries you.